**Q: I assumed AI tools for scientific writing only handle short, plain-text drafts. Is that the limit of Bluenote's Claude-based agents too?**

No. According to Anthropic's case study on Bluenote, a company that builds AI agents on Claude for life sciences organizations, the agents generate complex scientific documents that run to multiple hundreds of pages. The output is more than plain text, because the documents include in-text tables, figures and citations. The case study puts the time to generate such a document at minutes.